**Model swap first or API version first on Amazon Bedrock?** We have Claude calls on a model numbered below 4.7. Some go through an Anthropic SDK, and others set the API version directly. The target is `2026-10-21`.

**Answer:** Swap the model first. Bedrock makes Claude API version `2026-10-21` available only for Claude 4.7 and later models, so a call to a model numbered 4.6 or lower can't adopt it.

Until the swap, hold those calls on their present API version. For the SDK code, that means keeping the SDK version you run today, since the SDK's major version determines the API version. For the code that sets the version directly, keep sending the value it sends now. After a call is on a Claude 4.7 or later model, you can move it to `2026-10-21`.